`started_by_user` names the human who started an agent-owned remote session in the Compliance API (Claude Enterprise organizations only). It is filled only when such a person was recorded, so a Claude Tag session can have it set to `null`. On these agent-owned sessions, for instance a Claude Tag session begun by a Slack mention, the `user` field is `null` and `agent_id` holds the ID of the agent, which begins with the prefix `cagt_`.